**New to this, sorry. Do I always have to send a password when my React Native app joins a Zoom meeting, or can I leave it off?**

It depends on the meeting. The Zoom plugin, a partner-built Claude plugin in the anthropics/knowledge-work-plugins GitHub repository, addresses this in its React Native join-meeting example. According to that example, `password` is optional in the API shape of `joinMeeting` in `@zoom/meetingsdk-react-native`, meaning the object you pass doesn't have to contain it. However, the meeting's own settings may make a password mandatory, and in that case you need to supply one. The example includes the field, with a placeholder value:

```tsx
import { useZoom } from '@zoom/meetingsdk-react-native';

const zoom = useZoom();

await zoom.joinMeeting({
  userName: 'participant-name',
  meetingNumber: '123456789',
  password: 'meeting-password',
  userType: 1,
});
```

By contrast, wrapper validation requires `meetingNumber` and `userName`.